`/ip-legal:ip-clause-review` and `/ip-legal:oss-review` are two review commands in the IP Counsel Plugin of Anthropic's claude-for-legal repository:

```
/ip-legal:ip-clause-review [file]
/ip-legal:oss-review [repo / file list]
```

The clause review examines the IP clauses in an agreement: assignment, license grant, IP indemnity and OSS reps, where OSS stands for open source software. The OSS review takes a repo or a file list and checks open source license compliance, covering copyleft obligations, attribution and license compatibility.